**I can see `output_tokens` on the usage object in the Anthropic Python SDK, but where's the breakdown for reasoning, and is it safe to read directly?**

The breakdown sits one level deeper. The Claude API reports overall output at `response.usage.output_tokens` and the thinking portion at `response.usage.output_tokens_details.thinking_tokens`. Anthropic's Python example checks the details object before touching it:

```python
output += response.usage.output_tokens
if details := response.usage.output_tokens_details:
    thinking += details.thinking_tokens
```

The `:=` assigns the details to `details` and tests them in one step, so `thinking_tokens` is read only when the details are present. Here `output` and `thinking` are running counters that start at zero. Thinking is part of the output total, so the two numbers shouldn't be added together.